A journal editor wants help tightening an author's manuscript, but he refuses to let anything be altered silently. His habit has been to save a copy first and compare the two versions line by line afterward.

Tracked changes mode in Claude for Word removes the need for that comparison. Claude for Word is the Word add-in for Pro, Max, Team, and Enterprise plans, and in this mode every edit that Claude makes lands as a revision, a proposed change that stays pending until someone decides on it. The editor enters tracked changes mode, asks Claude to tighten a paragraph, and then opens Word's native review pane, where he accepts or rejects each revision just as he would for a human colleague's edits.